**Q: server.json for a remote-only MCP server. What goes in it?**

`server.json` is the metadata file you publish to the MCP Registry (currently in preview). For a Model Context Protocol server reachable only at a public remote endpoint, it must include a `remotes` entry, and `packages` can be left out:

```json
{
  "$schema": "https://static.modelcontextprotocol.io/schemas/2025-12-11/server.schema.json",
  "name": "io.github.my-username/weather",
  "title": "Weather",
  "description": "A remote MCP server for weather information.",
  "repository": {
    "url": "https://github.com/my-username/mcp-weather-server",
    "source": "github"
  },
  "version": "1.0.0",
  "remotes": [
    {
      "type": "streamable-http",
      "url": "https://weather.example.com/mcp"
    }
  ]
}
```

Each item in `remotes` here gives a transport `type`, `streamable-http` in this example, and the endpoint's `url`. That URL has to be publicly accessible. Replace the name, title, description, repository and URL with your own server's values.